**I made a skill in Claude that my coworkers keep asking me for. I've never touched git, though. I'm assuming I'd have to learn it before I could put the skill in our organization's library?**

That assumption is mistaken: publishing a skill or plugin to your organization's library in Claude requires no git. Once a skill or plugin you built is published there, everyone in your organization can find it and use it. Whether you can publish freely depends on a setting that your organization's owners choose in admin settings on claude.ai, where publishing can be Open, Requires review, or Off.